**Q: I think I'm still signed in to Claude for Government on a computer I no longer use. Where do I check that, and where can I see what access I have?**

Both are in the web portal. In a browser, open your agency's Claude for Government address followed by `/gateway`, and sign in.

The **Sessions** page lists every place you are signed in. Find the row for the one you want to end and select **Sign out** on that row.

The **Account** page answers your other question: it shows who you are and what access you have. Questions about that access go to your organization's owner.